**Q: I sent `/reload-plugins` to my Claude Code desktop app session through Remote Control and nothing reloaded. What am I missing?**

In a session without an interactive terminal, such as the desktop app, the Agent SDK, or non-interactive mode with `-p`, the command runs only when you type it into the session yourself. If it arrives another way, such as through Remote Control or a message relayed from Slack, it reloads nothing and replies:

```text
/reload-plugins isn't available over a remote connection in this session.
```

To apply your plugin changes, enter `/reload-plugins` directly in the desktop app's prompt box, or put it in the `-p` prompt for a non-interactive run. Running the command in these sessions requires Claude Code v2.1.260 or later.